`example_skill`, the inline example in the Anthropic Terraform provider's `anthropic_skill` documentation, writes `SKILL.md` as a heredoc (`<<-EOT`) in a `file` block's `content`. Front matter between `---` lines holds `name` and `description`, and the Claude skill's instructions follow. Supporting files, such as `sql-style/conventions.md`, go in further `file` blocks under the same top-level directory.

```terraform
file {
  path    = "sql-style/SKILL.md"
  content = <<-EOT
    ---
    name: sql-style
    description: Write SQL that follows the team's house style.
    ---

    Lowercase keywords, one clause per line, CTEs over nested subqueries.
  EOT
}
```